A setup script that needs to put a Claude Code plugin on a machine can do so with no Claude Code session open. By default the plugin lands at user scope; adding `--scope project` enables it for everyone in the repository, and `--scope local` enables it for you in that repository only. A terminal line such as `Installed plugin: formatter@your-org (scope: project)` marks completion. That output comes from the shell command `claude plugin install`, here run as `claude plugin install formatter@your-org --scope project`.